**Addepar and BlackRock connectors**

Addepar and BlackRock each have a connector in Claude for Financial Advisors, Anthropic's suite of connectors and workflow skills for advisors. The Addepar connector gives advisors governed access to portfolio data, analytics and workflows across public and private markets. The BlackRock connector works through Advisor Center and brings BlackRock's portfolio construction expertise, model portfolios and institutional analytics into Claude.